Because a test of the **Continue with Claude** dialog box (beta) involves deploying to the authorization server your listing uses, ordinary visitors could meet a Claude sign-in button that fails when they click it. Prevent that ahead of the deployment by displaying the button to testers alone, with a cookie check as one method, and confirm that the login page identifies your test browser as belonging to a tester. The tester's email address also has to be on the **Test users** list. All of this applies when the OAuth app's **Who can link** setting reads **Test users only**.